Several teams at an insurance software company have asked to use Anthropic's terminal coding tool, and the request has landed on Hannah, who leads IT. She does not write application code herself. Her questions are about getting the tool set up across the company, governing its use, and introducing it to teams in an orderly way.

Claude Academy addresses her role directly on its Claude Code page, in an entry titled "For admins and IT." It is aimed at people deploying Claude Code across an organization, and it points to guides on three topics: setup, governance, and rollout. Those line up with Hannah's three questions. Developers on her teams can learn the tool itself through Claude Code 101, the introductory course, while she works from the admin guides to plan the deployment.